**Q: New to Claude Managed Agents here. I'm building a small dashboard. Do I have to download every session and event and sift through them in my own code?**

No, Claude Managed Agents can narrow the results for you. Additional filtering and sorting options were added on May 6, 2026, and these filters are supported:

- Sessions can be filtered by status.
- Events can be filtered by type.
- Events can be filtered by creation time.

For a dashboard, the status filter lets you list only the sessions in the state you care about. The creation time filter lets you look at events from a particular period, and the type filter limits results to one kind of event.